**Decision guide: breaking organization analytics out by product**

The Claude API's organization analytics endpoints do not all treat the `product` dimension alike. Check which values an endpoint can return before building a per-product chart.

**You want skill usage per surface.** Call Get Skill Usage (`GET /v1/organizations/analytics/skills`, Claude Enterprise plan, `read:analytics` scope) with `group_by[]=product`. Only then does each row carry `product`, set to one of five canonical Cost & Usage names: `chat`, `claude_code`, `cowork`, `office_agent` or `chat_cowork_unified`.

**You want skill usage per Office application.** Grouping by product stops at `office_agent`. Open that row's `office_metrics` object for the per-surface breakdown.

**You want skill activity under Chat and Cowork unified.** This feature places Cowork's features inside claude.ai chat. A skill row's optional `chat_cowork_unified_metrics` object reports use recorded while members had it turned on, with `chat` for conversations and `sessions` for Cowork sessions. Where the feature is not available, the object is left out of the response, and `chat_cowork_unified` is not accepted as a `product` filter value.

**You want plugins per surface.** On `/plugins`, expect only `cowork`, `claude_code` and `chat_cowork_unified`. These are the only surfaces with plugin attribution, so `chat` and `office_agent` rows do not occur.

**You want artifacts per surface.** On `/artifacts`, the values are `chat`, `claude_code`, `cowork` and `chat_cowork_unified`, the surfaces that create artifacts. `office_agent` is not among them.

**You want chat projects.** Leave `product` out entirely. `/apps/chat/projects` does not support the dimension and rejects a `product` entry in either `group_by[]` or `filter[]`. A client that adds the same product grouping to every analytics call therefore needs an exception for this endpoint.